Sheet-music scans for an orchestra's library sit in Amazon S3, next to a folder of cataloging instructions. The librarian's developer wants an agent to read both straight from the bucket, and has so far run its tools on an office computer.

With Claude Managed Agents on Amazon Bedrock (beta), the choice of sandbox settles this. Keeping skills in Amazon S3, and naming S3 files and folders in a new session, work only with Amazon Bedrock AgentCore Runtime, which runs the tools in the AWS account. The developer can set the session's `environment_id` to an AgentCore Runtime ARN and use the bucket. Staying on the office computer means that the instructions, as a skill folder, and the scans must be in that sandbox. Either way the skill is the library's own, because Amazon Bedrock offers no prebuilt skills.